Halfway through an afternoon of thesis revisions, a doctoral student keeps being stopped by a cap and wants to know which upgrade gives more room. Claude's individual plans have two usage limits, one every 5 hours and one every week. Anthropic's pricing page lists both as "Limited" on Free, 1x on Pro and 5x on Max. Ultra differs: it has no 5-hour limit for verified accounts, and its weekly limit is 10x.

If the short window is what interrupts him, Max raises it to 5x, and Ultra removes it provided his account is verified. The weekly limit remains on Ultra. His habits matter as well, because how fast a limit is reached depends on the model he uses, how long his chats are and how large his files are.